**Q: A friend mentioned Base44. What is it, and do I need to be a programmer to use it?**

You don't need to be a programmer. Anthropic's July 2026 customer story about the company describes Base44 as a vibe-coding platform that lets anyone, regardless of technical ability, build full stack applications and websites. The customer base covers a wide span. At one end are small businesses with no developers, and at the other are companies using Base44 to build full SaaS (software as a service) products. Yoav Orlev, Base44's Head of Product, pointed to small businesses building things they otherwise lacked the time, budget or knowhow for, such as a digital storefront or a shift-management application for restaurant staff.